An end customer's zero data retention (ZDR) approval can be withdrawn by Anthropic. The Claude API returns no error when a request goes through the wrong workspace, so failed requests won't reveal the change. A vendor should read the data retention exemption status on each customer's user profile on a schedule. When a status is no longer `active`, that customer's requests go back to the workspace with 30-day retention.